Accuracy and peace of mind about data concerns rank as top priorities for clients of Quillit, the qualitative research product developed by Civicom, according to its Product Manager, Jason Deniega. Implementing Claude was a straightforward process in the account given by Anthropic's case study. In that same case study, Deniega reported that Quillit was very satisfied both with how Claude performed and with the support its Anthropic account manager provided.